After a request is sent to a workspace that uses the Enterprise Frontier Safeguards beta on Claude Models on Google Cloud (Anthropic managed), an encrypted form of the prompt, response, and model reasoning sits in the customer's own bucket for a limited number of days, up to 28. The encrypted content is Sealed Safety Data, and the time that it spends in the bucket is the retention period.